**How do I go back a few steps in Claude Code?**

*Claude went down the wrong path. Also, this is a session I resumed from yesterday. Too late?*

Press `Esc` twice, or type:

```
/rewind
```

Either one lets you return the code, the conversation, or both to an earlier checkpoint, which is a restore point Claude Code creates for each prompt that starts a turn. You can also summarize part of the conversation from a message you select. Resuming is no obstacle: checkpoints are stored with the conversation, so `/rewind` still reaches them in a resumed session. One limit applies. Changes a Bash command made to a file are not undone unless Claude had already used its file editing tools on that file in the conversation.